A real-estate listing helper appends "Keep it brief" after every batch of function output that it returns to Claude. When Claude reads a neighborhood web page and queries the agency's database in the same step, the next request gets a 400 `invalid_request_error`:

```text
`web_fetch` tool use with id `srvtoolu_01HxbWnMRmbWyMfUtJKC45rA` was found without a corresponding `web_fetch_tool_result` block
```

The reminder is the cause. Claude called `web_fetch` directly, and because a client tool (the database function) was called alongside it, the Claude API deferred the fetch. Any block placed after the `tool_result` blocks, text included, signals that the assistant turn has ended. The fetch is then left unresolved in a closed turn, so the request is rejected. Removing the trailing text fixes it: the follow-up carries only `tool_result` blocks, and the reminder can be sent as its own user message after the turn completes.